`system` is a top-level field in a Claude Messages API request body (`POST /v1/messages`) that carries the system prompt. It can be given as an array of text blocks, where each block has `"type": "text"` and a `text` string. Anthropic's beta example with `claude-opus-5-5` uses a single block that states a date, placed beside `messages` and `model`.

```json
"system": [
  {
    "text": "Today's date is 2024-06-01.",
    "type": "text"
  }
]
```